**Q: Alias vs. pinned snapshot vs. model ID for Claude models: where's this explained?**

The Claude Platform documentation has a page for exactly this, titled "Model IDs and versioning." It explains how model IDs, aliases, and pinned snapshots work: https://platform.claude.com/docs/en/about-claude/models/model-ids-and-versions.

A model ID is the string that identifies a model, and it can differ by platform. Claude Opus 5.6, for example, is `claude-opus-5-6` on the Claude API, Microsoft Foundry, Claude Platform on AWS, and Claude Models on Google Cloud (both Google managed and Anthropic managed). On Amazon Bedrock (bedrock-runtime) it is `global.anthropic.claude-opus-5-6`. For how aliases and pinned snapshots relate to IDs like these, go to "Model IDs and versioning."